When a small business owner asks something that takes one sentence or one number to answer, the chat reply is the deliverable, and wrapping a page around it would be noise. A page earns its place only for output that gets revisited, printed, passed along or copied from, for instance a checklist or dashboard, and even then the owner also receives a brief answer in chat. Anthropic's small-business plugin sets this test for its skills in `artifact-style.md`.